`demand-received` and `subpoena-triage` are the two triage skills for inbound items in `litigation-legal`, the Litigation Counsel Plugin of Anthropic's claude-for-legal repository. `demand-received` triages an incoming demand for merit and options and cross-checks it against the portfolio of matters. `subpoena-triage` classifies a subpoena, analyzes its scope, burden and privilege, and produces an objections framework together with a compliance plan. Like all output of the plugin, each triage is a draft for attorney review.